**Do I really have to leave a terminal window open to keep my machine connected to Claude Science?**

That depends on the machine you connected with remote control. A Linux machine can stay connected after you close the terminal, provided you answer yes when setup asks to keep it running.

For a Mac or for WSL on a Windows PC, leave the terminal open to stay connected, and run the remote control command again after a restart. You can copy that command at claude.ai/science by selecting **Add compute** under **Remote compute**. Any machine that restarts also needs to be allowed again before your chat uses it.